**The API rejected my event with `model_does_not_support_mid_conversation_system`. I thought `system.message` worked with any model in Managed Agents?**

It works only with some. In Claude Managed Agents (beta), the API returns that rejection when you send `system.message` to a session whose primary model doesn't accept the event. Confirm that your primary model supports it before you build a feature on it.

On a model that does accept it, `system.message` appends privileged system-level context to the session. Its reach is wider than a single exchange: the context applies to the turn it accompanies and to all subsequent turns, so write it as something that should keep holding for the rest of the session.